**Design Note: Moving From Chat to a Delegated Workflow**

*The limitation.* The Claude Academy course AI Fluency for Scientists (beta) points out that a person in a chat directs every step. The AI therefore saves time only while that person is present. Working agentically means handing over a whole workflow instead, and handing off a workflow and testing whether its result can be trusted is one of the course's three stated outcomes.

*What gets built.* In the agentic part of the course, a learner produces a tested skill that does part of their work the way they would do it, and an agent that reports on their field every week.

*Where the scientist sits.* The course describes five roles for splitting work with an AI, and two of them treat the workflow as a system that the AI runs in full.

- In "You running the system," meant for routine work that repeats, the scientist is outside the workflow. The job is to watch the results and improve the workflow by fixing its weakest step.
- In "You calibrating the system," the concern is hard cases, where the AI doesn't know what good looks like. The scientist reviews the hardest of them and explains what the AI got wrong.

*Related outcomes.* The course's other two outcomes concern how a scientist asks for help. One is requesting answers that can be checked, with code, assumptions and sources on display. The other is obtaining help with the analysis of sensitive data while not sharing the data itself.